Tomás maintains a build bot and expected his first call to Claude to hand back one finished string. He logged the return value, saw an object, and couldn't find the answer in it.

What he got is a stream of messages. In the TypeScript Agent SDK, `query()` returns a `Query` object, which extends `AsyncGenerator<SDKMessage, void>` and adds further methods of its own. Each value the generator yields is an `SDKMessage`, delivered as it arrives, and the generator's return type is `void`. The way to read it is a `for await` loop:

```typescript
import { query } from "@anthropic-ai/claude-agent-sdk";

for await (const message of query({ prompt: "Hello" })) {
  console.log(message);
}
```

Since a `Query` is more than a bare generator, Tomás can also keep the object in a variable when he wants its additional methods.